An application that uploads files to Claude Platform while also listing, retrieving, downloading and deleting them draws on one shared allowance for all five kinds of operation. That allowance belongs to the organization and is distinct from the limits on Messages API traffic. It is the Files API rate limit, so heavy use of one file operation leaves less room for the others.